Claude Desktop on 3P (Claude Desktop on a third-party provider) calls for the latest Claude Desktop release on each device when an organization moves from Claude Enterprise. Two version thresholds matter in particular. A device moving from an earlier third-party configuration to the Enterprise Admin Console should be on 5.11492.0 or later before its user signs in, because earlier releases migrate fewer items. Session export needs 4.23118.0 or later on both devices. Version requirements change between releases.